An online game studio has a Python moderation tool that signs in to the Claude API with its Okta identity. Other teams want the same arrangement for a Go matchmaking service, a C# admin panel and a TypeScript support bot, and each asks where the Okta token goes.

The mechanism is Workload Identity Federation, where Anthropic exchanges an Okta-issued JWT for a short-lived access token. The Anthropic SDKs name the option that receives the Okta token differently:

| SDK | Option |
|---|---|
| Python | `identity_token_provider` |
| TypeScript | `identityTokenProvider` |
| PHP | `identityProvider` |
| C# | `IdentityTokenProvider` |
| Go | `option.WithFederationTokenProvider()` |
| Java | `IdentityTokenConfig` |
| Rust | `.identity_token()` |

The matchmaking service therefore uses `option.WithFederationTokenProvider()`, the admin panel sets `IdentityTokenProvider`, and the support bot sets `identityTokenProvider`. Each service still obtains its JWT by calling Okta's `/v1/token` endpoint.